**Waiting for a party versus waiting for a clock**

On a self-hosted sandbox in Claude Managed Agents (beta, header `managed-agents-2026-04-01`), a tool call can stall in two distinct ways. One kind waits for a party to act, and the other waits for a time limit.

The first kind involves custom tools. Suppose an agent calls a custom tool and the session becomes `idle` with stop reason `requires_action`. Two explanations fit: the call needs your tool confirmation, or no worker or client serves that tool. The status alone does not separate them. An operator who assumes that the tool lacks a server may redeploy a healthy worker while the call is in fact waiting for a confirmation. The timing also deserves a look, because a session that shows this status with no error event shortly after a worker claimed it can instead point to a memory store that failed to mount.

The second kind involves wrapped MCP servers, which a worker calls through an MCP client. Here a party did take the call, but the server behind it hung. Consider a worker written with the Go SDK whose MCP client has no timeout. The call goes unanswered for 325 seconds, at which point the worker's tool call limit acts as a backstop and turns it into an error tool result.

The remedies follow from the cause. A waiting custom tool call needs either your confirmation or a worker or client that serves the tool. A hanging MCP call on the Go worker needs a timeout on the MCP client, so that the 325-second limit is not the only way out.